**Lookup by starting model: no-thinking code sent to Claude Sonnet 5.6**

Find the way your Messages API code avoids thinking today, then read what `claude-sonnet-5-6` does with it.

| Current model | How the code avoids thinking | Result on Claude Sonnet 5.6 |
| --- | --- | --- |
| Claude Sonnet 5.5 | `thinking={"type": "between_tools"}` | 400 `invalid_request_error` (message A) |
| Claude Sonnet 5, Sonnet 4.6, Sonnet 4.5, Sonnet 4, Haiku 5.5, Haiku 4.5 | `thinking={"type": "disabled"}` | 400 `invalid_request_error` (message B) |
| Claude Sonnet 4.6, Sonnet 4.5, Sonnet 4, Haiku 4.5 | No `thinking` field | Runs with thinking, no error |

Message A:

```text
"thinking.type.between_tools" is not supported for this model. Use "thinking.type.adaptive" and to minimize thinking, set "output_config.effort" to "low".
```

Message B:

```text
"thinking.type.disabled" is not supported for this model. Use "thinking.type.adaptive" and to minimize thinking, set "output_config.effort" to "low".
```

The third row is the one that error logs won't reveal: the request succeeds while its behavior changes.

All three rows lead to the same four edits. Select adaptive thinking, where the model determines when and how much to think, by sending `thinking: {"type": "adaptive"}` or dropping the field. Start with effort at `low`. Increase `max_tokens`. Make the response code handle thinking blocks.

In Python, a Claude Sonnet 5 call with `max_tokens=4096`, `thinking={"type": "disabled"}` and `output_config={"effort": "high"}` turns into this:

```python
client.messages.create(
    model="claude-sonnet-5-6",
    max_tokens=20000,
    thinking={"type": "adaptive"},
    output_config={"effort": "low"},
    messages=[{"role": "user", "content": "..."}],
)
```